A program that drives Claude Code through `claude -p` with `--input-format stream-json` should go on reading stdout right up to the moment the run exits if it wants background work to complete. Closing stdout as well as stdin can end background commands and Monitor watches early, ahead of their completion or timeout. The sign that this happened is on stderr, where Claude Code writes `Nothing reads the output any more`.